A teenager has finished a puzzle game spread over twelve code files and wants others to share and change it freely. He is unsure whether the legal wording belongs in one place or in every file.

The appendix "How to Apply These Terms to Your New Programs," at the end of the GNU General Public License version 3 (GPLv3), advises him. It says it is safest to attach the notices to the start of each source file, because that most effectively states the exclusion of warranty. Each file should have at least the "copyright" line and a pointer to where the full notice is found. The author should also add information on how to be contacted by electronic and paper mail. The appendix is reproduced in THIRD_PARTY_NOTICES.md in Anthropic's anthropics/skills GitHub repository, which includes GPLv3 for FFmpeg 7.0.2.